The Claude Approvals GitHub App is a second GitHub App, needed before Claude can approve a pull request that `claude[bot]` opened. Setup takes two steps. An owner of the GitHub organization installs it on the repository from github.com/apps/claude-approvals/installations/new. Then an Owner or Claude Ship admin who also owns the GitHub organization links the app to the Claude organization at claude.ai/settings/claude-approvals/github/finish. If that person can't link it, contact Anthropic support.